**`costUsd`, `durationSeconds` and `claudeVersion`**

These three fields in the JSON result of Claude Code's `claude plugin eval` describe the run of the suite itself. `costUsd` is the estimated cost at list price, with judge calls included. `durationSeconds` is the elapsed wall-clock time in seconds. `claudeVersion` is the version of Claude Code that ran the suite.

```bash
jq '.costUsd, .durationSeconds, .claudeVersion' aggregate-result.json
```